Pytest has graded a Claude-powered legal-citation formatter for a year, and its maintainer worries that using `/claude-api build-eval` means throwing that suite away.

It does not. The Claude API skill's `runner-scaffold.mjs` is the starting point only when no runner exists to adapt. An existing eval runner stays in place, with one condition: before the hillclimb loop (`/claude-api hillclimb`, which adds variants such as `v1`) starts, the runner must be checked for the same properties the scaffold has.

The maintainer's checklist is therefore the scaffold's feature list: the `--variant` / `--model` / `--reps` / `--timeout-s` flags, rep-aware filenames with resume, frozen-pairwise-reference handling, read-only `_state.json`, jittered backoff, a per-case wall-clock ceiling, a served-model assertion, a harness-integrity gate and a failure sidecar.